# Questions about the beta tool runner and message threads

**Does my tool loop use a message thread even though I never asked for one?**
It may. A message thread (beta) lets the Claude Messages API hold the conversation briefly, so each request sends only what is new. The beta tool runner uses one by default when two conditions hold: the SDK release ships the thread helper (for example Python `anthropic` 2.2.0 or TypeScript `@anthropic-ai/sdk` 1.2.0, or later), and the platform supports threads.

**What happens if the API refuses to thread a request?**
The runner's thread is set to `continue_unthreaded`. After a `thread_unsupported_request` error, the runner sends the same turn again without the `thread` field and omits the field for the rest of the run.

**How do I opt out?**
Turn the thread off at the moment you create the runner:

```
Python:      tool_runner(..., thread=False)
TypeScript:  toolRunner({ ..., thread: false })
```

**My agent adds a tool halfway through a run. Is that allowed?**
Not on a thread, where `system` and `tools` stay the same from turn to turn. You have two options. Build a new runner when the change happens, which starts a new thread, or create the runner with the thread off from the start.

**Is anything else at risk when the tools change?**
Yes, if the conversation carries over. On models such as Claude Opus 5.6, a different `system` or `tools` value makes the existing `thinking` and `redacted_thinking` blocks invalid, and the request can fail with a 400. Remove all of those blocks from the conversation you pass on. Claude Opus 5.6 then answers without that earlier reasoning.